Elevator technicians carry a tablet app whose agent pulls fault codes and orders parts through the company's code. Signal vanishes in lift shafts. When it returns, the app opens a new connection, yet a parts request made during the gap is never acted on.

For a Claude Managed Agents session created with async tools (`async_tools={"type": "enabled"}`), recovery has two parts. The client reconnects, again and again if needed, until the turn is over; a stream can drop, and the server can also end it without an error after several minutes with no event. After reconnecting, the client reads the session's history for what it missed, which is where the lost `agent.custom_tool_use` event turns up.

Waiting for an idle to flag the missed call is unreliable, because the session stays `running` while other work continues. Recording each call's event ID before starting it keeps the part from being ordered twice.